**New to this: I want a system instruction for Claude that's tied to a turn instead of the whole chat. Is there such a thing, and does it work on Vertex AI?**

Look at turn-scoped system messages, which use `clear_at`. They are in beta on Google Cloud Vertex AI, and also on the Claude API, Claude Platform on AWS, Amazon Bedrock and Microsoft Foundry.

Enable them with beta `mid-conversation-system-clear-at-2026-08-21`. On Vertex and on Bedrock, pass that value as a beta.

Model support is the same as for mid-conversation system messages: Claude Opus 4.8, 5, 5.5 and 5.6; Claude Fable 5, 5.1 and 5.2; Claude Mythos 5, 5.1 and 5.2; Claude Sonnet 5.5 and 5.6; and Claude Haiku 5.5. Claude Sonnet 5 is excluded.